**Large, slow, old or other-provider session files on an SSH host**

A session file larger than 64 MiB can drop out of the saved sessions that Claude Desktop lists with `/resume` in an SSH remote session. So can a file that takes too long to check, one that contains a reply from another provider, or one in a folder with many newer session files. The way to continue such a session is from a terminal on the host. In these cases the user may see `Only recent sessions that ran on Amazon Bedrock are listed.`